**My script timed out while rejecting a spend limit increase request with the Claude API. Is it safe to retry? And I assume the same call can undo an approval that a colleague made by mistake?**

Retrying is safe, but your second assumption is wrong. The Deny Spend Limit Increase Request endpoint, `POST /v1/organizations/spend_limit_increase_requests/{spend_limit_increase_request_id}/deny`, is idempotent on requests whose status is already `denied`. If your first call went through before the timeout, repeating it leaves the request denied.

An approved request is treated differently. Calling deny on a request whose status is already `approved` returns HTTP 400, so this endpoint cannot reverse your colleague's approval. Have the script handle a 400 as a possible sign that someone approved the request first.